Lwazi Kamau maintains the backend of a food delivery app. His team already tracks production errors in Sentry, and he does most of his coding in Claude Code. He wonders whether something exists that would let him debug from the same place he writes code, and whether other developers actually use it.

The Claude plugin marketplace on claude.com lists a plugin called Sentry. It is built for Claude Code, and its stated purpose is help with debugging. The listing describes it as a "Sentry Plugin for Claude Code to help with debugging including MCP and skill capabilities," so it bundles both MCP capabilities and skills.

On the question of adoption, the Sentry listing showed 38,810 installs. It also has a "View source" link for the plugin's source, which Lwazi can open before he decides to install it.